The Java SDK for the Claude API covers two things: the Claude API itself, and tool use defined through annotated classes. The annotated-class form of tool use is in beta, so Java code that relies on it is relying on a beta capability. One product is missing from the Java offering: the Agent SDK is not yet available for Java. Plans for a Java codebase should therefore count on API calls and beta annotated-class tool use, not on an Agent SDK.